Claude's Microsoft 365 connector can gain permissions after an organization has approved it. If your organization gave its approval before Anthropic added a permission, any request that needs the added permission fails with a permission error. To fix it, send an Owner or your Microsoft administrator the steps to approve added permissions, so that they can follow them.